**What's the colon doing in front of the model name?**

*I'm new to Ruby and saw `model: :"claude-opus-5-6"` in some Claude API code. Typo? And what else goes into that call?*

It isn't a typo. The leading colon makes the model name a Ruby Symbol, which is how a basic request in the Anthropic Ruby SDK names Claude Opus 5.6. The whole request goes through `client.messages.create`:

```ruby
require "anthropic"

client = Anthropic::Client.new

message = client.messages.create(
  model: :"claude-opus-5-6",
  max_tokens: 16000,
  messages: [
    { role: "user", content: "What is the capital of France?" }
  ]
)
```

Three arguments appear there: the model, a `max_tokens` value of 16000, and a `messages` array holding one hash with a `role` and its `content`. The response lands in `message`.